**We're evaluating Claude Mythos 5.1 alongside Claude Fable 5.1. Is there separate prompting advice to learn, and must I apply all of it up front?**

Anthropic documents the behavioral differences and prompting patterns for Claude Fable 5.1 and Claude Mythos 5.1 together, as one set. It isn't meant to be applied wholesale. Prompts written for Claude Fable 5 should perform well on Claude Fable 5.1 without changes, and only a handful of behavioral differences are worth knowing about. Start from the symptom you observe and use the matching pattern. Little text between tool calls points to asking for progress updates, for instance, while whole files rewritten for small changes points to preferring targeted edits.